Rosa runs a small bicycle repair shop and advertises on X, the social network whose ads are also known as Twitter Ads. She already works in Claude and wants to handle her advertising there too: setting up new ads, adjusting the ones that are running, and seeing how they performed.

X Ads by Markifact fits her case. It is a plugin listed in the Claude marketplace, at https://claude.com/marketplace/plugins/x-ads-by-markifact. Its listing describes its purpose in one line: "Create, manage and report on X Ads in Claude."

Those three verbs match Rosa's three needs. Creating covers her new ads, managing covers her changes to them, and reporting covers her look at the results. The listing says the plugin works through Markifact's X Ads (Twitter Ads) MCP, and it adds a condition that applies to her account: "Every change waits for your approval."